# Self-test: detaching and moving EFS storage

These exercises cover customer-owned storage for Enterprise Frontier Safeguards (EFS), in beta on Claude Platform, using the Admin API and the Python SDK.

**1. A workspace's `safeguards_storage` and `transcripts_storage` both name the same Amazon S3 bucket. How many requests does a full detach need?**

One is enough. Both fields live under `inference_data_privacy`, each field that names the bucket is set to type `internal`, and a single update can carry both.

**2. Why does this detach request mention `human_review`?**

```python
import anthropic

client = anthropic.Anthropic()

workspace = client.beta.organization.workspaces.update(
    "wrkspc_01JwQvzr7rXLA5AGx3HKfFUJ",
    inference_data_privacy={
        "safeguards_storage": {"type": "internal"},
        "human_review": {"type": "enabled"},
    },
    betas=["efs-2026-10-01"],
)

privacy = workspace.inference_data_privacy
if privacy and privacy.safeguards_storage:
    print(f"safeguards_storage: {privacy.safeguards_storage.type}")
```

A detach that leaves Anthropic Human Review off might be refused. Type `enabled` turns the review back on as part of the same update.

**3. Is the bucket fully detached after the request in exercise 2?**

Only if `transcripts_storage` doesn't name it. Otherwise that field needs type `internal` as well.

**4. What does the request do to the workspace, and when?**

It takes the workspace off EFS, though not right away. Once the change is in effect, new Sealed Safety Data goes to Anthropic-managed storage, unless the workspace returns to Legacy Zero Data Retention (ZDR).

**5. An organization on Google Cloud Storage wants a new bucket. What comes first?**

A conversation with the Anthropic account team comes first, since Anthropic limits how many buckets there can be.